Seo Pop is a plugin listed in the Claude marketplace, at claude.com/marketplace/plugins/seo-pop. Its subject is SEO (search engine optimization) together with AI search. The listing describes the plugin's scope as "SEO and AI search for one site or many", so Seo Pop is presented for work on a single website as well as for work across several websites.